**Which header value wins in Claude Desktop on 3P**

Request headers for the inference connection can come from the `inferenceCustomHeaders` key and also from the program that produces the token. If each sets `X-Org-Route`, the program's value overrides the configured one, because its headers are merged on top. The program delivers them by printing this to stdout in place of a bare token:

```json
{ "token": "...", "headers": { "X-Org-Route": "prod" } }
```

This is the JSON output form of a credential helper.